Eight in 10 organizations believed, as of late 2025, that AI agents had already delivered measurable return on investment (ROI), and a further 1 in 10 expected more economic impact to come later. Anthropic characterized the returns reported by the 80% as actual ROI, as opposed to pilot results or projected value. The survey was run by Anthropic and Material for The 2026 State of AI Agents Report.